After a request to `GET /v1/organizations/workspaces/{workspace_id}` on the Claude API comes back with HTTP 200, the body is JSON describing one Workspace. In the published example, it carries the identifiers `id`, `compartment_id`, `external_key_id` and `user_profile_id`; the timestamps `created_at` and `archived_at`; and the fields `name`, `display_color`, `tags`, `type` and `data_residency`. This payload from Get Workspace is called the `Workspace` object.